**What Anthropic announced on November 9, 2026**

On November 9, 2026, Anthropic's claude.com changelog reported a new option for people who wanted faster output from Claude Fable 5.2. The entry summarized the offer as "Up to 2.5 times the output speed at $16 and $80 per million input and output tokens." The feature that became available for Fable 5.2 that day was Fast mode, which Anthropic described as the same model with a faster setup.